**Which fields does Claude Desktop on 3P always need for Claude Platform on AWS, regardless of auth method?**

Two fields apply to AWS sign-in, AWS profiles, API keys and helper scripts alike. **Workspace region** is the workspace's AWS region, such as `us-west-2`, and sets the key `inferenceAnthropicAwsRegion`. **Workspace ID** is the ID that starts with `wrkspc_`, and sets the key `inferenceAnthropicAwsWorkspaceId`.

Both values are in the AWS Console under **Claude Platform on AWS > Workspaces**. The region determines the address that Claude Desktop calls, and it doesn't determine where inference runs. On top of these two fields, each method adds its own, such as **AWS profile name** for an AWS profile.